**Q: Who can back a change proposal to the MCP spec? Is it easier to get accepted if the Core Maintainers back it instead of a working group?**

A: A Specification Enhancement Proposal (SEP) for the Model Context Protocol has two possible sponsoring groups. One is the working group whose scope covers the SEP, which approves it through its own decision-making process. The other is the Core Maintainers.

Neither route lowers the bar. Both lead to the same review and the same acceptance requirements, including a working prototype and a vote in which more than half of the Core Maintainers are in favor. Plan on the working group route, because Core Maintainer sponsorship is the exception and they generally will not sponsor SEPs.